Back from two weeks of leave, Sam can't remember the state of his web shop's repository. He is about to paste a folder listing and his recent git history into Claude Code so that it has something to work from.

Starting Claude Code in the right place makes that unnecessary:

```
cd web-shop
claude
```

Running `claude` in a directory gives Claude Code access to the files in that directory and its subdirectories. It also gains access to the git state: the current branch, uncommitted changes and recent commit history. Sam can ask, "Which branch am I on, and what did I leave unfinished?"

His shared configuration files live outside the project folder. Whether Claude Code can reach files elsewhere depends on the permission mode that Sam is using.